Why does a wordy agent cost more than its visible output suggests? Whatever the model writes in a Claude API agent loop is sent back as input on all the turns that follow. The first charge is also the steep one: on Claude Fable 5.1, Claude Fable 5.2, Claude Opus 5.5, Claude Sonnet 5.5, and Claude Haiku 5.5, output tokens are priced at five times input tokens. Both effects point to the same lever, which is asking for shorter answers.